A newsroom's tools team manages its fact-checking agents in Terraform and leaves the lock file out of version control. A fresh build machine picked up a newer minor release of the provider, and the team had assumed that only a major version could require configuration edits.

The Anthropic Terraform provider generally keeps to Semantic Versioning 2.0.0 conventions, with two caveats. A minor version can include some changes that are not backward compatible. The provider is also in beta, so resource types and their arguments may change in ways that force you to update your configuration.

The remedy is to commit the Terraform lock file. With the lock file in the repository, the team decides when to move to a new provider release. It can then schedule the upgrade for a time when someone is ready to adjust the configuration for any changed resource types or arguments.